**Being clear and direct**

"Being clear and direct" is a prompting technique for Claude taught in the Claude Academy course "Claude with Amazon Bedrock". It applies to the first line of a prompt and rests on two principles, clarity and directness. In practice, the writer opens with simple language that leaves no room for ambiguity about what Claude is supposed to do.